Anthropic's advice for scoping Claude Tag is to start with a baseline profile in a few channels, read the audit trail, and then extend access where the work justifies it, one deliberate grant at a time. The company also says that the teams getting the most out of Claude are those that grant it generous access from the start and pare that access back depending on their organization's admin preferences.